**Timeline: Miro's Influencer Content Reviewer**

Nicole Judson, Influencer Marketing Manager at Miro, described to Anthropic how Claude Cowork, Anthropic's tool for letting Claude complete knowledge-work tasks autonomously, entered her review process. The stages below follow her account.

**Canvas 2025, the baseline.** At this Miro event, 64% of influencer content was live within 48 hours.

**The bottleneck.** For Miro's global event series, Judson managed nearly 90 influencers across three events, and the goal was to have all of their content live within 48 hours. The errors she caught were often small, such as capitalizing "Sidekicks" or using "Canvas 26" instead of "2026 Miro Canvas" as the event's name. Multiplied across that many creators on a compressed timeline, they consumed an enormous amount of time without requiring creative judgment.

**The idea.** Judson saw a LinkedIn post from a creator marketing leader who was using Claude Cowork for a first pass on influencer scripts against a brief. In her words, "it clicked immediately."

**The build.** She created the Influencer Content Reviewer. When an influencer submitted a script or caption, she ran it through alongside the event brief, which set out what to cover, how to reference products, the naming conventions, and what was off-limits before the announcement. She said the output cut review time in half and was reliably clean on brand consistency and brief adherence. Questions of creative judgment stayed with her: whether a piece sounded authentic to the creator's voice, whether the story landed, and whether the framing was on-brand without being stiff.

**Canvas 2026, the outcome.** With Cowork in place, the three events averaged 99% of content live within 48 hours. Judson said Cowork was central to making review fast enough for that window.